**Q: Do session budgets fall under zero data retention or HIPAA eligibility? I figured transcripts vanish once a session stops.**

Transcripts don't vanish. Sessions in Claude Managed Agents (beta) are stateful resources, and their transcripts persist until you delete them.

Managed Agents, session budgets included, is not eligible for zero data retention (ZDR). The one exception is self-hosted Managed Agents under Legacy ZDR. It is also not eligible for HIPAA, and that status applies to all Managed Agents sub-features, so the budget feature (a hard spend cap on a session) is no different.

The endpoints these data handling terms apply to are `/v1/agents`, `/v1/sessions` and `/v1/environments`.